**Q: For Claude Managed Agents webhooks, my plan is to record `event.id` as soon as a request arrives and answer 204 to any repeat. Sound right?**

The key is right, but the timing will lose replies. Anthropic retries failed deliveries with the same top-level `event.id`, so it works as an idempotency key. Mark an id handled only once handling has finished, though: if the first attempt threw, the retry has to be processed or the reply is gone. The Linear bridge quickstart in anthropics/claude-quickstarts also handles the overlap case. A duplicate that arrives while the first attempt is still running gets a 503, not a 204, because acking it would mark the event delivered while the outcome is still unknown.